`grant_required` is an error that a platform offering Enterprise Frontier Safeguards (EFS) can get when it registers a customer's bucket with that customer's user profile ID. The correct response is to contact the Anthropic account team. Dropping the user profile ID and retrying the registration is not an acceptable workaround.